# Glossary: six terms for image input on Claude Platform

Vision, Claude's ability to read images, is available on every Claude model. These terms come up when building with it.

**`url` source.** One of three ways to fill an `image` content block, alongside `base64` and a Files API `file_id`. Choosing `url` in place of `base64` has Claude read an image hosted online. Amazon Bedrock and Claude Models on Google Cloud (Google managed) accept base64 sources only.

**Allow images and PDFs by URL.** The organization setting that must be on for `url` sources to work. It is on by default, an organization admin can switch it off, and a change can need up to an hour. It is offered only on the Claude API, Claude Platform on AWS, and Claude Models on Google Cloud (Anthropic managed).

**Capabilities page.** The Claude Console page (https://platform.claude.com/settings/capabilities) holding that setting. Web search, web fetch, and the MCP connector each have their own separate setting there.

**Absolute pixel coordinates.** The form in which a model such as Claude Opus 5.6 reports points and bounding boxes. They refer to the image the model processes after any resizing, and they are approximate. Pre-resize the image or rescale the results to line them up with the original, then verify them.

**`"oversized_image": "error"`.** A marker for an image block that turns an oversized image into a rejected request instead of a resized one. Coordinate workflows benefit, since a resize changes the pixel grid that the returned coordinates describe.

**Image metadata.** Information stored in a file alongside the picture itself. Claude neither receives nor parses it, so any such detail that Claude Opus 5.6 needs belongs in the prompt text.